Missing a single exclusivity clause could cost a beverage distributor a whole sales territory, and the owner keeps repeating that the agent must catch everything in 120 retailer contracts. The current batch reads each contract once and merges the notes.

When a miss is costly, as in a review, an audit, research, or any job where accuracy or completeness is stressed, a dynamic workflow run in Claude Managed Agents (beta) can take a second look. The developer adds this to the agent's `system` prompt:

```text
In a run, use one agent per contract. Then have a second agent review every contract, not only the flagged ones, and look for what the first one missed. Anything that fails review is redone and reviewed again.
```

The price is about one more agent per item, roughly 120 extra here, and each uses tokens. The owner should hear that up front. For a job meant to be cheap or fast, the line stays out.